**How do I open a Claude artifact without a mouse?**

*My trackpad died mid-conversation and the thing Claude built is sitting right there in the chat. Can I get into it with just keys?*

Yes. Press Tab until you reach the artifact in the conversation, and then press Return (the key labeled Enter on Windows keyboards). The artifact opens in a panel beside the conversation, and focus, meaning the place your next key press goes, moves to that panel. From there, Tab takes you through the buttons in the panel's header, and further presses carry you into the artifact itself. To go back from the artifact to the header, press Shift+Tab. In Safari, Tab can skip buttons and links, so press Option+Tab if that happens.